**`input_schema` with nested objects, arrays and optional fields**

A Claude API tool's `input_schema` is JSON Schema and is not limited to one flat string. The `create_calendar_event` example tool from Anthropic's tool use tutorial combines an array (`attendees`), a nested object (`recurrence`) and optional fields. Only `title`, `start` and `end` are required. In Python:

```python
input_schema = {
    "type": "object",
    "properties": {
        "title": {"type": "string"},
        "start": {"type": "string", "format": "date-time"},
        "end": {"type": "string", "format": "date-time"},
        "attendees": {
            "type": "array",
            "items": {"type": "string", "format": "email"},
        },
        "recurrence": {
            "type": "object",
            "properties": {
                "frequency": {"enum": ["daily", "weekly", "monthly"]},
                "count": {"type": "integer", "minimum": 1},
            },
        },
    },
    "required": ["title", "start", "end"],
}
```